Python was the one language Claude could run in Anthropic's secure, sandboxed environment when that capability reached the Claude API in beta on May 22, 2025. A developer who wanted Claude to execute Python, and not merely write it, used the code execution tool. Bash commands and direct file manipulation were not part of that first release; they came with v2 of the tool, a beta launched on September 2, 2025, that replaced the original.